# Report Template: Presenting the Results of a Claude API Fast Mode Trial

Use this outline to write up a trial of fast mode so that a reader can decide whether to pay for it.

**1. What was tested.** State that fast mode is set with the `speed` field on a request. Explain its position: among the latency tradeoffs, the levers that give up dollars, capability or answers for seconds, it comes first, because the request still runs on the same model. The price is money, and capability is untouched.

**2. Terms read from the Fast Mode documentation.** Record the current answers, since they decide whether the feature fits at all:

- which part of a request it speeds up
- how it is rate-limited
- what the price multiplier applies to
- what it cannot be combined with

**3. Measurements.** Report numbers from your own workload, one row per configuration.

| Configuration | Seconds | Eval score | Cost |
|---|---|---|---|
| Current | | | |
| Output shape specified | | | |
| Lower effort level | | | |
| Fast mode | | | |

The middle rows are required. An output shape tells the model what form the answer takes, and effort sets how many tokens the model spends. Both can reduce output tokens, which moves the same latency term that fast mode targets, and neither adds cost. They earn no exemption from testing: fill in their eval scores (results on your scored task set) with the same care as the fast mode row.

**4. Cost check.** Add the fast mode spend to the configuration's total and say whether it stays within your cost limit.

**5. Recommendation.** Base it on the gap between fast mode and what the changes that add no cost achieved by themselves.